Claude prompt caching has a 20-block lookback window, and one oversized turn can exceed it. If a single turn appends more than 20 positions, the previous cache entry falls outside the lookback. Each Claude API request then rewrites the entire conversation to the cache, although the payloads are byte-identical. In counting positions, a run of parallel tool calls collapses into one. Payload diffs and cache diagnostics cannot localize this cause, so the shape of the turn is what to inspect.